# Rollout plan: giving a live triage agent a helper

A triage agent in Claude Managed Agents is managed as an `anthropic_beta_agent` (a type that calls a beta API) in the Anthropic Terraform provider. It was created in one apply and hasn't changed, so its `version` attribute is 1. The goal is to let it delegate to a researcher agent without moving every session at once.

**Phase 1: add delegation.** The `multiagent` argument takes an object with a single key, the dated type name `multiagent_20261001`. That type lets an agent hand work to subagents, start workflow runs and consult an advisor model. Its settings, `subagents`, `workflows` and `advisor`, sit one level inside it.

```hcl
resource "anthropic_beta_agent" "triage" {
  # other arguments omitted
  multiagent = {
    multiagent_20261001 = {
      subagents = {
        enabled = {
          predefined_agents = [
            { agent = { id = anthropic_beta_agent.researcher.id, version = anthropic_beta_agent.researcher.version } }
          ]
        }
      }
    }
  }
}
```

Any change to an agent publishes a new version, so `version` rises with this apply.

**Phase 2: decide which sessions get it.** Sessions that give only the agent's ID run the latest version, which now includes delegation. Sessions that give the ID together with version 1 stay on version 1. Name the version wherever the old behavior has to continue.

**Backing out.** Reverting the commit isn't enough. When `subagents`, `workflows` or `advisor` disappears from the configuration, the agent holds on to its current value, so delegation would remain on. Switch it off explicitly:

```hcl
multiagent = {
  multiagent_20261001 = {
    subagents = { disabled = {} }
  }
}
```

This edit changes the agent as well, so it publishes another version with a higher number, and sessions that name only the ID use it.